As a query built into the `ant` CLI, `--transform` extracts fields from the response that a Claude API call returns. Because the extraction happens inside `ant`, the command-line tool for the Claude API, no separate program such as `jq` has to be added to the pipeline. It is one of the features that distinguish `ant` from calling the API with `curl`.